`group.tags` holds a row's value for each tag in `group_by[]`, nested under the tag's namespace, in the Claude API's beta Get Cost By Dimension response (`GET /v1/organizations/analytics/cost`):

```json
{"claude_project": {"cost_code": "CC4410"}}
```

A value is null for usage that has none for that key, and the whole field is null unless a tag is grouped on. Keys match ignoring case, so a returned key can differ in case from the one sent. Under `claude_apps`, a value that isn't one of the key's values shows as `anthropic:unknown:<id>`, where `<id>` is the value's ID, or as `anthropic:unknown` if it has no ID. These labels work as filters.